No expiration date is attached to a Compliance Access Key when it is created, whereas a Console Admin API key can have one. That difference narrows down date-related failures on the Claude Compliance API: the key involved is a Console Admin API key (`sk-ant-admin01-...`) whose date has gone by, and it must be replaced with a new key. The API signals this state with HTTP 401, type `authentication_error`, and the message `API key has expired.`